**Procedure: reviewing a pending tool call before you answer it**

Some tool calls in a Claude Managed Agents session pause until a person approves or denies them. Two situations produce the pause: the call falls under an `always_ask` policy, or it falls under `auto` and the server reaches no determination. This procedure handles the call from a terminal with the `ant` CLI.

**Prerequisites.** The CLI must be version 1.32.0 or later, and the session must exist in your workspace. Its ID is available from the create response, from `ant beta:sessions list`, or from the Claude Console.

**Connect with detail visible.**

```bash
ant beta:sessions connect sesn_011CZkZAtmR3yMPDzynEDxu7 -v
```

The `-v` flag is short for `--verbose`. It starts the view with tool inputs and results, token usage, and status events on screen. If you connected without it, Ctrl+O reveals the same detail, and pressing it again hides it.

**Recognize the prompt.** While a call is pending, the input line reads **Allow tool call?** Read the tool's input in the transcript before deciding.

**Pick an answer.**

| Choice | Use it when |
| --- | --- |
| **Yes** | The call should go ahead. |
| **No** | You are denying the call without comment. |
| **No, and tell the agent why** | You are denying the call and have a reason to pass on. |

Each of the three answers reaches the session as a `user.tool_confirmation` event. With the third, the CLI places the text you type, for example "Use the staging database", in the event's `deny_message`.